No error appeared when a developer at a commercial print shop saved her job-queue agent, and the tool host was correctly listed as allowed. Yet the agent has none of the tools for checking print jobs. The host's name resolves only to an address beginning with `192.168`.

This is the default behavior of self-hosted Claude Managed Agents. Its server connects to an allowed Model Context Protocol (MCP) hostname, the name of a service that gives agents tools, only at a public address. If the name resolves only to private addresses, the agent can still be saved, but its MCP tools are missing.

Her address falls in `192.168.0.0/16`, so she keeps the name in `mcp.allowed_hostnames`, adds it without a port to `mcp.private_hostnames`, and applies the change. She should list it as private only if she controls its DNS records.